Claude Sonnet 4.6 is a Claude model that Anthropic removed from two places for some plans: the model selector in Claude and the model list in Claude Code. In Claude, the removal covered the Free, Pro, Max, and Ultra plans as of December 8, 2026. In Claude Code, it covered the Pro, Max, and Ultra plans as of December 17, 2026. Anthropic recommends Claude Sonnet 5.5 as the replacement. Team and Enterprise plans and Claude Platform (API) were not affected.